**For the gateway credential on self-hosted Claude Managed Agents, do I paste the key into `env.var`? And what would Azure need instead?**

Don't paste the key. `inference.credentials.env.var` holds the name of the environment variable that contains the key, and credentials never go in the settings file. It is required when `inference.credentials.supplier` is `env`. Here `MY_GATEWAY_KEY` is an example name:

```yaml
inference:
  provider: gateway
  credentials:
    supplier: env
    env:
      var: MY_GATEWAY_KEY
```

The `azure` supplier requires `inference.credentials.azure.scope` instead. That is the scope the server requests Microsoft Entra ID tokens for. Build it from the application ID URI or the application ID of your gateway's app registration, followed by `/.default`. Both settings apply only with `inference.provider: gateway`.